**I've listed our offices and main API servers for IP allowlisting. What breaks if that's all?**

**Answer:** With Claude Managed Agents, three other sources of traffic tend to be overlooked when setting up IP allowlisting (beta, first-party Claude API only), and each fails differently:

1. **Servers that send tool results or approvals.** If they are unlisted, sessions waiting on them remain paused.
2. **Self-hosted sandbox workers, plus the sandboxes they launch.** Without these addresses, sessions can stay queued or stop making progress.
3. **People and scripts that stop agents.** They lose the ability to interrupt a session, which then keeps running.

Check all three against your list, and have the organization admin add their public IPv4 and IPv6 addresses before saving.